**Q: Some rows in our Claude Enterprise security center say "Not attested" or "Shown for information." Are those failures under another name?**

No, they are separate statuses. Each security control in the security center, which compares your Claude settings with Anthropic's recommended configuration, has one of four:

- **Passed:** the control matches the recommendation.
- **Failed:** the control doesn't match, and the page explains why it matters and where to change it.
- **Not attested:** a person needs to confirm the control.
- **Shown for information:** the control is reported but not judged.

Of the two you're seeing, Not attested is waiting for someone to confirm it, while Shown for information carries no pass or fail judgment.